**The `credentials` argument of `anthropic.Anthropic` for AWS federation**

`credentials` on the Python `anthropic.Anthropic` client accepts a `WorkloadIdentityCredentials` object, which sets up Workload Identity Federation with the Claude API. The object takes a token provider function plus the federation rule, organization, service account and workspace IDs. Once built, the client makes ordinary calls such as `client.messages.create`.

```python
import os

import anthropic
import boto3
from anthropic import WorkloadIdentityCredentials


def get_sts_web_identity_token() -> str:
    sts = boto3.client("sts", region_name="us-east-1")
    resp = sts.get_web_identity_token(
        Audience=["https://api.anthropic.com"],
        SigningAlgorithm="RS256",
        DurationSeconds=300,
    )
    return resp["WebIdentityToken"]


client = anthropic.Anthropic(
    credentials=WorkloadIdentityCredentials(
        identity_token_provider=get_sts_web_identity_token,
        federation_rule_id=os.environ["ANTHROPIC_FEDERATION_RULE_ID"],
        organization_id=os.environ["ANTHROPIC_ORGANIZATION_ID"],
        service_account_id=os.environ["ANTHROPIC_SERVICE_ACCOUNT_ID"],
        workspace_id=os.environ.get("ANTHROPIC_WORKSPACE_ID"),
    ),
)
```